Suppose that distributing agent skills over the Model Context Protocol (MCP) calls for a change to the registry schema. The Skills Over MCP Working Group can state what it needs as requirements, yet its charter places the schema decision itself outside its scope. Ownership of that schema rests with a different group, the Registry WG.